# Briefing: the Zoom plugin's `contact-center/android` skill

**What it is.** The skill is one part of the partner-built Zoom plugin in Anthropic's GitHub repository anthropics/knowledge-work-plugins. Its file is `partner-built/zoom-plugin/skills/contact-center/android/SKILL.md`, and its subject is the Zoom Contact Center SDK for Android.

**What it is for.** Its description names native Android chat, video, ZVA and scheduled callback integrations, plus campaign mode, service lifecycle, and rejoin handling.

**How it is configured.** The frontmatter marks the skill as not user-invocable and lists seven trigger phrases:

```yaml
name: contact-center/android
user-invocable: false
triggers:
  - "contact center android"
  - "zcc android"
  - "zoomccinterface android"
  - "zoomccchatservice"
  - "zoomccvideoservice"
  - "releasezoomccservice"
  - "android rejoin"
```

**Which skills it chains to.** Two other skills in the Zoom plugin are named as common chains. For Contact Center app and engagement context, it points to `zoom-apps-sdk`. For Contact Center API automation, it points to `rest-api`.

**What comes with it.** Four quick links lead to deeper material: `concepts/sdk-lifecycle.md` on the SDK lifecycle, `examples/service-patterns.md` on service patterns, `references/android-reference-map.md` as an Android reference map, and `troubleshooting/common-issues.md` on common issues. Under operations, the skill lists `RUNBOOK.md`, described as a "5-minute preflight and debugging checklist."

**Official documentation.** The skill links to Zoom's own pages at https://developers.zoom.us/docs/contact-center/android/ and https://marketplacefront.zoom.us/sdk/contact/android/index.html.